**Questions and answers: building a slide deck with Claude**

**I need a deck that draws on twenty source files. Should I start in PowerPoint?**
Start in Claude Cowork. It is the better fit when work pulls from many sources and ends in a deliverable. The same reasoning applies to a report assembled from a CRM and three Slack channels, or to a workflow that runs on a schedule.

**What happens after Cowork produces the first draft?**
Open the deck in PowerPoint and refine it with Claude in Microsoft 365, the add-in that works inside the Office apps. Most real work uses both tools in this way, and they hand off cleanly because the file is the same in both places.

**Will new slides match my company's look?**
Claude in PowerPoint reads the slide master, the fonts and the color scheme, and it builds slides to match them.

**Are the charts pictures?**
No. Claude in PowerPoint generates native, editable charts, not pasted images.

**How do I point Claude at one slide?**
Select it. Claude in PowerPoint operates on whatever slide you have selected.

**My numbers are in Excel. Do I have to explain them again in PowerPoint?**
No. One conversation with Claude in Microsoft 365 can carry context across the apps, so you can build the analysis in Excel and hand it to PowerPoint to make the slide. The same mechanism lets a Word memo act as the source for a draft reply in Outlook.